**Deciding which eval cases land in train and which in test**

Baseline results may already show which cases a Claude-powered app fails, but those scores must not decide how the eval is divided. Before an iterative improvement loop (a hill-climb) starts, chance decides whether a case goes to train, where its transcripts are read for fixes, or to test, where it is scored and left unread. The random draw is made within groups defined by the first entry in each case's tag list. That field is `tags[0]`, and the method is a random split stratified by it.